**My one-request priming batch is in flight with a 1-hour cache block. Can I fire off the rest right behind it, or leave them for whenever?**

Neither: send them as soon as the priming job is complete. In this Message Batches API pattern, the single-request batch writes your shared prefix to the 1-hour prompt cache, and the remaining requests with that prefix are meant to follow once it has finished. You have to monitor the job yourself to learn when it completes.

Waiting longer uses up the entry's lifetime, which is measured from the start of the request that writes or reads it. Good timing improves your chances without guaranteeing them, because cache hits for batch requests are best-effort: the requests can be processed concurrently and in any order.